A managed MCP allowlist alone doesn't stop Claude Code users from widening it. User, project, local and managed settings may each contribute entries, and for servers users add, Claude Code combines them all into a single list. An administrator who wants to prevent such additions needs two keys in managed settings: `allowManagedMcpServersOnly`, which ends the merging, and the list itself, `allowedMcpServers`.